**Q: Total beginner with Anthropic's admin tooling, sorry. What kind of Claude Code activity can I actually measure through an API, and how do I authenticate?**

A: The Claude Code Analytics API covers three aspects of activity: sessions, code changes, and tool usage. It reports daily metrics for each user, including sessions, lines of code, commits, pull requests, tool acceptance, and estimated cost by model. It is meant for organizations that use the Claude Platform, and it is part of the Admin API.

Requests authenticate with a Console Admin API key, which begins with `sk-ant-admin01-`. An organization admin creates that key on the Admin keys page in the Claude Console (https://platform.claude.com/keys/admin-keys). If you aren't an organization admin, ask one to create it.